**Q: Someone at a conference told me AIG uses Claude on the claims side too, not just for underwriting. Did I hear that correctly?**

You did. AIG extended Claude to its claims organization with a tool called Claims by AIG Assist. Anthropic's case study on AIG reports two results, both from early pilots. The time it takes AIG to respond to clients after a claim is filed dropped from days to hours, and coverage reviews went from hours to minutes. Because these numbers come from early pilots of Claims by AIG Assist, they describe that pilot stage and should not be read as figures for all of AIG's claims work.